**Ending a background session from inside**

Shutting down a Claude Code background session while you're attached to it takes a specific command, because the ways of leaving only detach. After `/exit`, `←`, `Ctrl+Z`, or two presses of `Ctrl+C` or `Ctrl+D`, the session is still alive and is listed in agent view (`claude agents`, research preview). A `/loop` that was between iterations also survives and begins its next pass at the scheduled time with nobody watching. The command that actually ends the session is `/stop`.